**Our pipeline crashes parsing `managed_settings.settings` as JSON, but only for some machines. What's going on?**

Those values were probably cut. Claude Code limits the `managed_settings.settings` attribute of the `claude_code.managed_settings_resolved` event to 8 KB of UTF-8, and a value that was cut is no longer valid JSON.

Check `managed_settings.settings_truncated` before parsing. It accompanies `managed_settings.settings` whenever that attribute is present, and is `true` for a cut value and `false` for a complete one. It arrives as a Boolean, so comparing it with the string `"true"` is a mistake. The settings attribute requires `OTEL_LOG_MANAGED_SETTINGS=1`, and the event requires Claude Code v2.1.274 or later.